**`--force-conflicts` and `.spec.replicas`**

`--force-conflicts` is the flag that resolves a Helm conflict on `.spec.replicas` in self-hosted Claude Managed Agents on Kubernetes. Such a conflict means that something other than Helm last changed the number of replicas. If `.spec.replicas` is the only field in conflict, run the same command again with the flag added.